Once the team practice profile for Anthropic's commercial-legal plugin has been written, the lawyer gets a chance to correct it and try it out. Claude is directed to summarize what it heard and invite corrections, then propose reviewing a contract as a test. A further offer, bulk-loading the renewal register, depends on a CLM (contract lifecycle management system) being connected. These closing steps are set out in the cold-start-interview skill from anthropics/claude-for-legal.